The hours ladder of the `quote-build` skill in Anthropic's Claude for Manufacturing plugin ranks sources of machine hours in four rungs, best available first. Rung 1 is a routing, rung 2 is closed-job actuals, rung 3 is geometry-derived hours, and rung 4 is first principles. The ladder is applied per operation. The highest rung that exists for an operation becomes its basis, and every other rung that exists is shown beside it as a cross-check.